A green tick appears next to the calendar integration in Yuki's scheduling assistant, but the agent has no calendar tools. Her TypeScript Agent SDK code shows the tick for every name in the `added` list that `setMcpServers()` returns.

In a `McpSetServersResult`, `added` names the MCP (Model Context Protocol) servers that Claude Code added or replaced, whether or not they connected. A server that failed to connect is in both `added` and `errors`, its failure text sits under `errors`, and `mcpServerStatus()` shows a `failed` row for it. Yuki should compare the two fields:

```typescript
function withoutErrors(result: McpSetServersResult): string[] {
  return result.added.filter((name) => !(name in result.errors));
}
```

Before Claude Code v2.1.257, a server whose connection attempt threw was reported only under `errors`.